Home, Add-ins is where a Windows user looks in Word once an admin has finished deployment in the Microsoft 365 Admin Center, while a Mac user goes to Tools, Add-ins. Either menu lets the person activate the Claude add-in, and signing in follows. These are the user-side steps that complete an organization's rollout of Claude for Word, the add-in that brings Claude into Microsoft Word.